Zero data retention (ZDR) eligibility extends to Claude Platform's browser use tool, with one caveat: restrictions apply to Covered Models. The tool, which lets Claude navigate, read, and interact with webpages, is client-side, so the browser runs in the developer's application. Anthropic doesn't execute the browser actions, and it doesn't retain page content beyond standard API handling.